The JWT signature in the Zoom Meeting SDK is a JSON Web Token that authenticates an application to use the SDK. It is generated server-side from two credentials, the SDK Client ID and the SDK Client Secret. The bot authentication reference in the Zoom plugin for Claude answers the question of when to use it with "Always": every Meeting SDK join requires a JWT signature.